Some operations in an OpenShell policy proposal can be turned down by the gateway at submission, before a human has reviewed them. NVIDIA's Policy Advisor guide (v0.1.2) has the agent correct and resubmit these first and only then wait on the others. The 202 response to this call shows which is which:

```
POST /v1/proposals
```

Every operation sent is covered, either by an ID in `accepted_chunk_ids` or by an entry in `rejection_reasons`.